**Q: In the commerce-agents performance flow, which numbers go in the metrics display and which go in the written reply?**

The merchant agent's `performance-insights` skill in Anthropic's anthropics/commerce-agents repository says to show figures with `present_metrics`. Each pick must be a measure that a tool returned in the current conversation, with its segment. Three kinds of figure belong in the text instead: a single date's value, a difference between two series, and a projection. The text also gives the comparison used and the one caveat that changes how to read the figures. When the movement traces to something operational, the skill says to make the last chip the hand-off to the flow that acts on it.